During code review of a utility-bill parser, a reviewer notices that the nightly batch job attaches the company's approved ID to its Claude calls, while a newer retry function builds its own headers and leaves the ID out.

The parser runs on Claude Platform with Enterprise Frontier Safeguards (EFS), using one user profile for the whole application. The company qualifies because it answers No to the question about end users and holds the key and bucket. On this path, the approved user profile's ID goes on every request, so the retry function needs it as well:

```
anthropic-user-profile-id: <approved user profile ID>
```

The requests also have to go through the workspace that has EFS turned on. The reviewer asks for the header in both code paths and confirms that the profile is used only with the company's key and bucket.